The default 5-minute lifetime in Claude prompt caching remains the right choice for a prompt used at a regular cadence of more than once every 5 minutes, such as a busy system prompt. Under that traffic the entry keeps refreshing at no additional charge, so the extra-cost 1-hour cache is unnecessary. Speed is no reason to switch either: both durations behave the same for latency, and long documents generally see improved time-to-first-token.